**Q: Our team usually prototypes first and adds oversight later. Did MVB Bank really set up its AI governance before building anything, and what did it consist of?**

It did. Anthropic's case study on MVB Bank says the bank's AI team worked with Information Security to put governance in place before the first build. Two rules cover the model's output. First, a person is always in the loop when AI is involved. Second, each "digital worker," MVB's term for its reusable automations, has a confidence threshold that is set through testing. Any result that falls short of that threshold goes to a person for review. The model then had to fit those controls, and MVB chose Claude.